An engineering manager at a ticketing startup came in one Monday to find the morning error report missing. The agent's access to the error tracker had stopped working, and nobody knew until the scheduled job broke. He wants a warning earlier than that.

His team uses the Sentry triage Managed Agents quickstart (`managed-agents/sentry` in `anthropics/claude-quickstarts`). Its Sentry OAuth credential is stored in a vault on Anthropic's platform, and Anthropic refreshes it with the stored refresh token. A refresh can fail when the grant is revoked or the upstream session lapses, and runs that used to work then show `mcp_authentication_failed_error`.

The quickstart's production notes recommend subscribing to the `vault_credential.refresh_failed` event on the same webhook that receives `session.status_idled` for report delivery. That way he hears about a lapsed grant before the next morning's run fails. The listed fix is to archive the credential and re-run setup:

```
./agents/setup.sh
```